**I always restart from scratch on the fallback model. Any downside?**

*I thought a clean restart was the safest retry after a refusal, even when server tools had run.*

With server tools, restarting has two costs. Under the fallback credit beta on the Claude Messages API, a refusal's `stop_details` carries `fallback_credit_token` and `fallback_has_prefill_claim`. If server tools have already run and `fallback_has_prefill_claim` is `true`, the token works only when the retry continues the partial response. Also, any retry that doesn't continue the response can run those server tools again and bill them again.

To continue, append the refused `content` as one assistant message at the end of `messages`, leave out tool calls that have no result, and trim trailing whitespace. The fallback model then picks up from there, and the tools that already ran don't run again.